**Why a Claude Code session is listed under one of its prompts**

When a saved Claude Code conversation is shown with the text of a prompt, nothing of higher priority existed for it. A name set by the user comes first, an AI-generated title second, and a conversation summary third, with a prompt as the final fallback. A copy of a conversation made through `--fork-session` or `/branch` has a session ID of its own, so it is listed apart from the original. These rules govern the rows of the session picker.